**Q: I run Claude Code in auto mode and count on its classifier checking every tool call. That stays the same in Code Mode, right?**

It changes. Code Mode is the experimental Claude Code feature in which Claude writes a piece of JavaScript that makes several tool calls in one step, and Claude Code runs that code in your session. In a Code Mode session, auto mode's classifier reviews the JavaScript code, and it does not review each tool call separately. If one piece of code searches, edits a file, and runs tests, the code is what gets reviewed. Check that you can accept this limit before you turn Code Mode on.